Tournament brackets from a community sports league app keep coming out wrong when venue limits, rest days and seeding rules interact. The app calls Claude Sonnet 5 at `medium` effort, and the developer has been stacking reminders into the prompt to make the model reason harder.

Shallow reasoning on a complex problem calls for a different lever first. The effort parameter tunes intelligence against token spend, and raising it to `high` or `xhigh` is preferred over prompting around the problem. That holds for hard workloads at `medium` that show under-thinking; direct prompting is for finer control afterward.

Where latency forces effort to remain at `low`, targeted guidance for Claude Sonnet 5 is the fallback:

```text
This task involves multistep reasoning. Think carefully through the problem before responding.
```

After raising effort, `max_tokens` should leave headroom for thinking.